**Q: I forgot to add any config to my MCP toolset. Did I just give Claude zero tools, or all of them?**

All of them. With the MCP connector (beta) in the Claude Messages API, an `mcp_toolset` is the entry in `tools` that controls one MCP server's tools. Its `default_config` and `configs` fields are both optional, and when neither is present the system defaults apply:

```json
{"type": "mcp_toolset", "mcp_server_name": "google-calendar-mcp"}
```

Those defaults are `enabled: true` and `defer_loading: false`. Every tool on `google-calendar-mcp` is therefore turned on, and none is deferred, meaning no tool's description is held back from the model at the start. If the server offers write or destructive tools that you didn't intend to expose, they are enabled too until you set `"enabled": false` for them.